**`BrowserReadPageConfig`, `BrowserRightClickConfig` and `BrowserScreenshotConfig`**

`BrowserReadPageConfig`, `BrowserRightClickConfig` and `BrowserScreenshotConfig` are objects defined by the Claude Messages API for its browser toolset. Each one holds the config overrides of a single tool. The first belongs to `read_page`, the second to `right_click` and the third to `screenshot`. They are among several per-tool config override objects that the API defines for browser tools.

```
BrowserReadPageConfig    -> read_page
BrowserRightClickConfig  -> right_click
BrowserScreenshotConfig  -> screenshot
```